"Which account pays for this?" asks Henrik, the bookkeeper at a two-person landscaping firm. His colleague wants to start sending job-cost dashboards from Claude over to Perplexity, and Henrik needs to know where the usage will be charged before he agrees.

The tool his colleague has in mind is Perplexity Computer, a plugin in the Claude marketplace that hands Claude dashboards to Perplexity Computer, which rebuilds each one in a new thread. Its listing answers Henrik's question directly: "Usage is billed against your Perplexity account credits." So when his colleague sends a dashboard through Claude's Share > Export > Send to menu using this plugin, the usage draws on the credits in that colleague's Perplexity account. The Perplexity credit balance is the one Henrik should watch for this plugin's usage.